**Fields of a base64 image block**

A base64 image block in the Claude Messages API has `"type": "image"` and a `source` object with three keys. `type` is `"base64"`, `media_type` names the format (here `image/jpeg`), and `data` holds the encoded string. The Python code below downloads a JPEG with `httpx2`, encodes it, and builds the block:

```python
import base64
import httpx2

image_url = "https://platform.claude.com/docs/images/vision-example.jpg"
image_data = base64.standard_b64encode(httpx2.get(image_url).content).decode("utf-8")

image_block = {
    "type": "image",
    "source": {"type": "base64", "media_type": "image/jpeg", "data": image_data},
}
```